**What the `beta:` namespace does for headers**

Commands that start with `beta:` in `ant`, the Claude API's CLI, address resources that are in beta, among them agents, sessions, deployments and environments. Each one attaches the `anthropic-beta` header appropriate to its resource, so the caller does not supply it.

```bash
ant beta:sessions:events list --session-id session_01...
```

A `--beta <header>` flag exists, but its only purpose is to replace the default header, for instance when opting into a different schema version. An ordinary call such as the one above leaves it out.